Lena manages a construction office, and her weekly status report from Claude arrived without the project tracker data. The week before, it hadn't arrived until she answered a question on screen.

Both symptoms come from how scheduled tasks in Claude Cowork, which run recurring work automatically, treat connector tools, the actions Claude takes in connected apps. If a person has set a connector tool to **Always ask**, or the organization requires approval for it, a scheduled task that uses the tool may wait for the person's answer or finish without the tool.

Lena's fix is to check the connector tools a task needs before scheduling it, looking for any set to **Always ask** or needing organization approval. One limit is outside her control: when her organization requires approval for a tool, she can't allow it for all scheduled runs, so a report that depends on it may keep waiting or omit that data.